**Since newer Claude model IDs have no date in them, I assume they never get retired and only the dated ones do. True?**

That's not how it works. Every Claude model ID has its own distinct deprecation and retirement schedule, and having a date in the name makes no difference. The dated `claude-haiku-4-5-20251001` has a schedule, and so does the dateless `claude-sonnet-4-6`.

A dateless ID from the Claude 4.6 generation or later maps to one fixed snapshot and doesn't roll forward to newer releases. The promise that the model stays constant lasts for the lifetime of that ID. If your application calls several Claude models, track each ID separately, because one ID's schedule tells you nothing certain about another's.